Nobody on a podcast network's three-person team wants to hand-craft certificates just to let Claude Enterprise search the episode archive's MCP server.

The setup token option for an MCP tunnel fits when the deployment can have a setup token, can reach `api.anthropic.com`, and can hold the certificate authority (CA) key. The stack's setup component creates a CA and the proxy's server certificate, then adds the CA using an Owner's setup token through the tunnel certificate API, which is in beta.

From the Docker Compose deployment directory, run this in bash or zsh and paste the token at the silent prompt:

```bash
(
  printf 'Setup token: '; read -rs API_TOKEN; echo
  export API_TOKEN
  docker compose run --rm -T -e API_TOKEN setup </dev/null
)
```

Setup writes its CA and the server certificate to `data/`, and keeps a CA that it finds there. Revoke the token as soon as setup passes.